During review of a Terraform change for a knitting pattern generator, someone notices that the Claude workspace is about to be given the very encryption key that protects the company's Google Cloud Storage bucket. The reviewer is right to block it. Two keys are involved when a workspace uses customer-owned storage under Enterprise Frontier Safeguards (EFS, in beta). One is the bucket's own key, created along with the bucket that holds the workspace's Sealed Safety Data. The other is the customer-managed key that can be attached to the workspace. These should be different keys.

The mistake matters because attaching a customer-managed key to a workspace is permanent. The team should pick a key other than the bucket's and be sure of that choice before attaching it.